**An operator reminder that stopped working in a long tool loop**

An agent appends "stay within the repository" after each tool result as a self-clearing system message (`clear_at: "next_user_message"`, beta), and the model seems to disregard it. The likely cause is frequency: operator instructions that come after every tool result can be dismissed as a prompt injection by Claude Sonnet 5.5, so it shouldn't get one each time. A related problem appears when an end user's words are relayed through a system message after tool results. There, Claude Haiku 5.5 can ignore them as an injection, as can Claude Sonnet 5.5.